A florist wholesaler's developer brought up a second machine for Claude's stock tools, asked Claude one question, got an answer, and marked the ticket done. A colleague asks how she knows the new machine handled it.

She doesn't yet. With several installs of a Claude Enterprise MCP tunnel, any connected tunnel client can receive a request, so the original host may have answered. To finish adding a Docker Compose host, she starts the stack there:

```bash
docker compose up -d
```

Next she checks the connection, then tests the tunnel with tool calls, repeating until this host's own `mcp-proxy` log shows `request completed` with status `200` or `202`. From then on, each new certificate from the first host, the one set up first, has to be copied to this machine.